Claude drafts the first explanations for why financial results moved at Mercado Libre, according to Anthropic's case study on the Latin American e-commerce and financial technology company. It does this because it is grounded in Mercado Libre's business context. The drafts are not final: the business and finance teams then validate them.